A turn-boundary cut in keep-tail compaction falls between an `assistant` reply and the next `user` message. Keep-tail compaction is the Claude Messages API beta that summarizes messages before the cut and keeps the rest verbatim. On a model with preserved thinking, this placement satisfies the condition on cut position, one of the conditions that keep thinking blocks in the kept turns valid. The other conditions must hold too. This Python slice makes such a cut when each turn is one `user` message and one reply:

```python
KEEP_TURNS = 2
split = -2 * KEEP_TURNS
older, recent = history[:split], history[split:]
```